**Can I name my marketplace `builtin`? Or `synced`?**

No to both. In Claude Code, `claude plugin validate` returns an Error when the `name` in `marketplace.json` is `inline`, `builtin`, `skills-dir`, `synced`, or `claude-plugin-test`. For `inline`, the message gives the reason: `Marketplace name "inline" is reserved for --plugin-dir session plugins`. The other four names each produce a variant of that message.

A separate check covers names that pose as an official marketplace. Those fail with the Error `Marketplace name impersonates an official Anthropic/Claude marketplace`. Choose a kebab-case name of your own, such as `acme-plugins`, and validate the marketplace again.